**Briefing: credential and request safeguards in `srt-proxy`**

`srt-proxy`, the standalone HTTP proxy of Anthropic's Sandbox Runtime, forwards only what a separate decider process allows, and the decider can supply credentials for outgoing requests. Four behaviours govern how those credentials travel and how the decider's judgement is protected.

**Cleartext.** By default an allow verdict cannot set headers on a plain-HTTP request, which keeps a credential from going out unencrypted. The flag `--plaintext-header-set` lifts that restriction.

**Credential format.** Classes listed after `--basic-credential-class <names...>` are sent as HTTP Basic, and their values are `user:password` encoded in base64. Classes not listed are sent as bearer tokens, with one exception: `github` to `github.com`.

**Echoing methods.** A response to `TRACE` or `TRACK` repeats the request, so it would carry a decider-supplied credential back to the client. The proxy therefore rejects these methods on its own, never asking the decider, with status `405` and deny code `method_refused`. This applies on plain HTTP and within a terminated tunnel. `TRACE` is the method that actually receives the `405`. For `TRACK`, the HTTP parser in Node and Bun 1.4 replies `400` with no deny code before any proxy code executes, and Bun 1.3 drops the connection with no reply.

**Bodies on bodyless methods.** `GET`, `HEAD` and `OPTIONS` are judged without their body. If one of them carries a body anyway, through a non-zero `Content-Length` or any chunked content, and the decider answers `need_body`, the client gets `403` with deny code `bodyless_method_body`. No data goes upstream, because the proxy will not present an empty body to the decider and then send the real one on.